Overnight, a film festival's programming tool began rejecting every press kit, logging `organization_media_urls_disabled`. Nobody had changed the code, and the links to the PDF kits still opened in a browser.

That error code comes from a Claude Console setting. An organization admin can turn off PDFs by URL, and afterward any request that references a PDF by URL fails this way. The developer should send the PDF as base64 data or by Files API `file_id` instead. The base64 route in Python:

```python
import base64
import httpx2

pdf_data = base64.standard_b64encode(
    httpx2.get(pdf_url, follow_redirects=True).content
).decode("utf-8")

block = {"type": "document", "source": {
    "type": "base64",
    "media_type": "application/pdf",
    "data": pdf_data,
}}
```

This block replaces the URL-based `document` block in the Messages API request. Large or frequently reused kits are better uploaded with the Files API and referenced by `file_id`.